Molly Villagra, a product counsel on Anthropic's legal team, created a dedicated Slack channel where Claude Tag, the product that brings Claude into chat tools like Slack, examines every marketing asset first. Anthropic's August 28, 2026 post reported that the channel compressed marketing legal review turnaround from a day (or longer) to 30 minutes per asset. The post cautioned that its turnaround times reflect individual employees' experiences with specific tasks, and that results vary with the task, the tools connected and how Claude Tag is set up.